**Moving an agent from Google-managed Google Cloud to Microsoft Foundry (hosted on Anthropic). Do I lose interleaved thinking on any model?**

No. Both platforms carry an identical list for interleaved thinking, which is reasoning that Claude does between tool calls. On Microsoft Foundry (hosted on Anthropic), the Messages API has it available on Claude Fable 5.2, Claude Fable 5.1, Claude Fable 5, Claude Mythos 5.2, Claude Mythos 5.1, Claude Mythos 5, Claude Opus 5.6, Claude Opus 5.5, Claude Opus 5, Claude Opus 4.8, Claude Opus 4.7, Claude Opus 4.6, Claude Sonnet 5.6, Claude Sonnet 5.5, Claude Sonnet 5, Claude Sonnet 4.6 and Claude Haiku 5.5. Those are the same seventeen models as on Claude Models on Google Cloud (Google managed).